A developer of a board-game catalog sends the same record layout with every Claude request. While drawing a diagram of the system, he wonders which parts of those calls are kept afterward, and for how long.

He is using structured outputs with a raw JSON schema, which make Claude's response follow a schema passed in `output_config.format`. On Claude Platform this feature has qualified eligibility for zero data retention (ZDR). Under those terms, his prompts and Claude's outputs are not stored. The JSON schema is the one thing cached, and it stays for up to 24 hours after its last use. Restrictions apply to Covered Models.

If he later adds `strict: true` to a tool definition, which turns on strict tool use, the same terms hold, because that feature runs through the same grammar pipeline.